Searching forum threads has given a developer three different answers about how long Anthropic holds data for a Claude API feature used in his aquarium-maintenance scheduler. He is about to put the most common answer in the project notes.

A better place to look is the feature's own page in Anthropic's documentation. Since storage needs vary across APIs and features, retention details are recorded feature by feature. The page states what data is held. Where a specific time to live (TTL) applies, meaning a set period before retained data is purged, the page also gives the retention duration.

He opens the page for each feature the scheduler calls and copies down those two items. He does not carry a duration from one feature over to another, and he expects a figure only where a specific TTL applies.